On US practice, the `brief-section-drafter` skill in the litigation-legal plugin of Anthropic's claude-for-legal repository notes that depositions, declarations and affidavits fall under different rules from PD 57AC, the England & Wales rule requiring trial witness statements to be in the witness's own words. It holds that the same discipline applies all the same, and warns: "A declaration in the declarant's voice that the declarant didn't write is a credibility problem at best."